**Q: For a demo, I'd love to talk into my laptop mic and watch text appear in the browser. Can Zoom Scribe do something like that?**

It can approximate it through pseudo-streaming, meaning repeated short file uploads, since Zoom AI Services Scribe has no documented real-time streaming API. The `scribe` skill in the partner-built Zoom plugin for Claude gives four steps:

1. Capture microphone audio in short chunks.
2. Upload each chunk through the async fast-mode wrapper, a request/polling layer around the single-file transcription call.
3. Poll for completion.
4. Append chunk transcripts in sequence.

The skill calls this a practical UI pattern for incremental transcript updates and a fallback demo pattern. It is not the preferred production architecture, nor a substitute for the `rtms` skill, which covers live media.